**Plugins and plugin marketplaces outside beta (Anthropic C# SDK 13.21.0)**

Plugins and plugin marketplaces gained support outside beta in Anthropic C# SDK 13.21.0, dated 2026-12-14. The beta plugins methods and commands stopped sending the `ce-plugins-2026-09-01` beta header, since the API no longer needs it. Beta callers faced a rename: the SDK method and the CLI command that write a plugin's installation setting went from set to update, the name they have outside beta. For those callers, an installation setting's target also lost its `organization_member` variant.